**Now that our MCP server handles page fetching for Claude Desktop on 3P, should I rewrite my rules and hooks to target the server's tool name?**

No. When a `managedMcpServers` entry takes over web fetch through `replacesBuiltinTools`, you continue to write rules and hooks on `WebFetch`, the built-in tool's name.

Domain rules add a requirement for the server, though. If a `domain:` deny or ask rule is in place, the tool named in `replacesBuiltinTools.WebFetch` must return `destination_url` in its structured content. Check this with whoever maintains the server. These rules are separate from `allowedEgressHosts` and the sandbox, which do not limit what the server reaches.